Kenji runs a puzzle website and wants a "how did it get there?" panel under each solution that Claude Sonnet 5.5 produces. His panel prints the reasoning field from the response, and it comes out empty every time.

He needs the `display` setting of extended thinking, the feature in which Claude reasons in `thinking` content blocks before answering. On Claude Sonnet 5.5 `display` defaults to `"omitted"`, which leaves the thinking text empty. Setting it to `"summarized"` makes the API return a summary of Claude's thinking. In the Anthropic Python SDK:

```python
response = client.messages.create(
    model="claude-sonnet-5-5",
    max_tokens=16000,
    thinking={"type": "adaptive", "display": "summarized"},
    output_config={"effort": "xhigh"},
    messages=[{"role": "user", "content": puzzle}],
)
for block in response.content:
    if block.type == "thinking":
        print(block.thinking)
```

His panel should allow for responses with no thinking block, since adaptive thinking lets the model skip thinking on some prompts.